**Why does a PHI checkbox appear every time I turn on Enterprise Frontier Safeguards?**

*I ticked a box about health information for one workspace. Now the Claude Console wants it again for the next. Bug?*

It's expected for certain organizations. The extra step applies when an organization that already has access to Enterprise Frontier Safeguards (EFS, in beta on Claude Platform) holds two arrangements with Anthropic together: Legacy Zero Data Retention (ZDR) and a Business Associate Agreement (BAA).

In that situation, the Claude Console presents a checkbox about protected health information (PHI) whenever EFS is turned on for a workspace, and the checkbox is required each time. Having a BAA doesn't make PHI acceptable in these workspaces: EFS isn't covered under the BAA, so don't send PHI to a workspace that uses it.